**I'm building an MCP server, and one step needs the user to do something in a browser. Can the server get Claude Code to open that flow?**

It can, through URL-mode elicitation. Claude Code 2.1.281 (September 23, 2026) added MCP URL-mode elicitation, which lets a server ask Claude Code to open a browser-based flow. The condition is the protocol version: it was added on 2026-07-28 protocol connections, so the connection between your server and Claude Code has to use that version of MCP. The release also covered servers that have no way to confirm that the browser flow was completed. In that case, Claude Code leaves no waiting dialog on screen.